**`callout` block in k12-lesson-plan-creation: how should it look in a Claude Doc?**

It should stand apart from the script around it as a block of its own. Anthropic's `k12-lesson-plan-creation` skill describes a `callout` as something the teacher has to find at a glance in the middle of a lesson. Its rendering guide, `claude-artifact.md`, gives Claude two ways to set one off in a Claude Doc: a quote block or a one-cell table. In either form, the callout's label goes in bold on the first line.